Seven parts make up the cover page placed ahead of Section 1 in a generated trial protocol. It opens with a metadata table and protocol identifier, continues with a confidentiality statement, sponsor information, the full title and regulatory identifiers, and closes with a footer carrying the identifier, version, date and a marking such as "Confidential". Industry-standard documents like pharmaceutical company protocols serve as the model. This layout is specified by the Step 2 Clinical Protocol Foundation subskill of the clinical-trial-protocol skill for Claude Code in anthropics/healthcare.